**We have Enterprise Frontier Safeguards on Claude Platform on AWS. Does that mean Access Transparency is already running everywhere?**

Don't assume so. Enterprise Frontier Safeguards, like Enterprise Data Controls, removes the need to request Access Transparency, the audit record of human access to your content by Anthropic personnel. On Claude Platform on AWS, as on Claude Platform and Claude Models on Google Cloud (Anthropic managed), it then turns on automatically for a workspace when you take certain steps in that workspace. Activation by this route is per workspace. If it is on for only some of them, your other workspaces get no records, so confirm the status of each workspace you care about.